# Following identity through one tool call in self-hosted Claude Managed Agents

Several credentials take part when an agent works, and each has its own origin and reach. In self-hosted Claude Managed Agents, you run the server, and workers are programs that take work from it and run the agent's shell and file tools in sandboxes.

**Getting work to a worker.** With each piece of work, the server hands the worker a token that it generated itself. This is one of only three origins for a credential the server accepts. The other two are credentials that you set or created and credentials that your identity provider issued. Anthropic issues none of them and holds none of them.

**Running code.** Code that the agent runs can call the server with any credential present in its sandbox. The environment key matters most here, because it can read events and post tool results in every session of its environment. Each session therefore gets a sandbox of its own, and the environment key stays outside it. The getting-started stack and the Kubernetes deployment stack are built this way.

**Identifying the agent.** A workload authorization grant names the agent, not a user. It holds the agent's ID, a tenant ID, and a workspace ID, and in the documented grant setup the last two are always `default`. Any scope and authorization server tenant (`aud_tenant`) set on a `wag` vault credential travel in the grant too.

**Receiving the answer.** An MCP server can write an access token into what it returns, such as a tool result, and the Managed Agents server doesn't always remove it. A token that stays becomes part of the session history. From there it reaches your inference provider (the service that answers model calls), workers, your database, its backups, and anyone who can read the session.